A cancer biologist has finished registering his merged 10x and Smart-seq2 data with `scvi.model.SCVI.setup_anndata` and now faces the model's settings. He would like concrete starting values for the latent size, the number of layers, the likelihood and the length of training.

The sysVI (System Variational Inference) workflow in the scvi-tools skill of Anthropic's bio-research plugin supplies them in its third step:

```python
model = scvi.model.SCVI(
    adata,
    n_latent=30,
    n_layers=2,
    gene_likelihood="nb"
)

model.train(max_epochs=300)
```

So `n_latent` is 30, `n_layers` is 2, `gene_likelihood` is `"nb"`, and training has `max_epochs` set to 300. The class is the standard SCVI model. Its awareness of system, meaning the technology behind each dataset, comes from the earlier setup call, which passes `categorical_covariate_keys=["system"]` along with `batch_key="sample"` and `layer="counts"`.